**How to upgrade the Anthropic Python SDK from 0.x to 1.x**

Moving the Anthropic Python SDK from a 0.x release to a 1.x release crosses a major version of the package. The move includes breaking changes and sets a new minimum Python version, so it needs more preparation than a version-number edit.

**Step 1: Open the upgrade guide.** It is `MIGRATION.md` in the `anthropics/anthropic-sdk-python` repository:

```
https://github.com/anthropics/anthropic-sdk-python/blob/main/MIGRATION.md
```

**Step 2: Check your interpreter.** The guide states the new minimum Python version. Compare it with the Python version on your development machines and in production before you change the dependency.

**Step 3: List the code you must change.** The breaking changes are given with before and after code. Search your project for each "before" pattern and note where it occurs.

**Step 4: Upgrade the package.** Copy the upgrade command from the guide and run it.

**Step 5: Rewrite the affected code.** Replace each old pattern with its "after" form. If you need exact Python syntax for a call, the same repository has runnable programs under `examples/`.

**If two sets of instructions disagree.** A major-version upgrade guide in an Anthropic SDK repository is the authoritative change list for upgrading the SDK package itself. You may have another upgrade document at hand, such as a team checklist. Where it conflicts with `MIGRATION.md`, follow `MIGRATION.md` and correct the other document.